# Which channel carries which message in MCP Streamable HTTP?

With the Model Context Protocol (MCP) Streamable HTTP transport at revision 2026-07-28, the purpose of a message determines where it goes. SSE means Server-Sent Events.

**The server wants to report on a request in progress.** Use that request's SSE response stream. The server may send `notifications/progress` or `notifications/message` there before the final response, provided they relate to the originating request. The final JSON-RPC response should end the stream.

**The server needs something from the client.** Sampling, elicitation and list-roots are embedded as input requests inside an `InputRequiredResult`, following Multi Round-Trip Requests (MRTR, SEP-2322). An independent JSON-RPC request on the SSE stream is prohibited. Protocol versions `2025-03-26` through `2025-11-25` allowed servers to send such requests on SSE streams, so older servers may behave differently.

**The client wants to learn about changes over time.** It sends a `subscriptions/listen` request. The reply is an SSE stream that stays open and delivers opted-in change notifications, for example `notifications/tools/list_changed` when a tool list changes or `notifications/resources/updated` when a resource is updated. Progress and other request-scoped notifications never go on this stream.

**The client wants to cancel a request.** It closes the SSE response stream, and that act is the cancellation signal. The server expects no `notifications/cancelled` message. That notification is the only client-sent one in the core protocol, and it is used only on the stdio transport. As a result, this revision defines no client-to-server notifications over Streamable HTTP.